**Design note: keep marketplace plugins as regular files in git**

*Scope.* Git repositories that serve as plugin marketplaces (catalogs of plugins defined by `marketplace.json`) for Claude Desktop on 3P.

*Decision.* Every plugin file is committed as a regular file. The repository uses neither git submodules nor Git Large File Storage (LFS) for plugin content, because Claude Desktop fetches neither.

*What goes wrong with a submodule.* A plugin whose folder is a submodule doesn't appear on the **Plugins** page. Users see "Some plugin files couldn’t load" there, sometimes together with "1 configured marketplace couldn’t load".

*What goes wrong with LFS.* Claude Desktop installs a placeholder where the LFS file should be, and the **Plugins** page can show the same "Some plugin files couldn’t load" warning. The larger risk lies with hooks. A hook that depends on the file stops working, so Claude may be able to take actions that the hook was written to block.

*Correcting an existing repository.* For a submodule, replace it with the plugin's files, then update `ref` on the marketplace entry if `ref` pins a commit. For LFS, the repository's owner takes the `filter=lfs` lines out of `.gitattributes`, runs `git add --renormalize .` from a clone that has the full files, and commits. Removing the lines without that command leaves the placeholders in the repository. After the push, any pinned commit needs updating, and the plugin's `sha` in `marketplace.json` counts as one.